Workspaces and environments are the units for separating untrusted code in Claude Managed Agents self-hosted sandboxes. Each trust boundary, meaning each group of workloads that should not trust the others, gets a workspace of its own and an environment of its own. In Python, a self-hosted environment is created like this:

```python
import anthropic

client = anthropic.Anthropic()

environment = client.beta.environments.create(
    name="self-hosted", config={"type": "self_hosted"}
)
```

An environment key (`ANTHROPIC_ENVIRONMENT_KEY`) covers one environment's work queue, so each of these environments has its own key.